Three hundred lines of glue code in a fitness-coaching backend stitch stream fragments into training plans and guess what went wrong when a connection fails. Every new bug report lands in that file.

For streaming error recovery on the Claude Messages API, the recommended practice is to lean on the Anthropic SDK, which has message accumulation and error handling built in. Accumulation means the SDK assembles the streamed pieces into a message for you. When text does not need processing as it arrives, the Python SDK streams internally and hands back the complete `Message`, identical to what `client.messages.create()` returns:

```python
client = anthropic.Anthropic()

with client.messages.stream(
    max_tokens=128000,
    messages=[{"role": "user", "content": "Write a 16-week marathon plan."}],
    model="claude-opus-5-6",
) as stream:
    message = stream.get_final_message()
```

This suits large `max_tokens` values in particular, because the SDK requires streaming there to avoid HTTP timeouts.